**Creating a cloud environment for Claude Managed Agents in Go**

*I've used Go for years, but these union types are new to me. What does the call that creates a Managed Agents cloud environment look like, and what comes back?*

Use `client.Beta.Environments.New` from the Anthropic Go SDK's `Beta` namespace. Give it a `Name` and a `Config`. The config is a union struct, and setting its `OfCloud` field selects the cloud variant:

```go
environment, err := client.Beta.Environments.New(ctx, anthropic.BetaEnvironmentNewParams{
    Name: "my-dev-env",
    Config: anthropic.BetaEnvironmentNewParamsConfigUnion{
        OfCloud: &anthropic.BetaCloudConfigParams{
            Networking: anthropic.BetaCloudConfigParamsNetworkingUnion{
                OfLimited: &anthropic.BetaLimitedNetworkParams{
                    AllowPackageManagers: anthropic.Bool(true),
                    AllowMCPServers:      anthropic.Bool(true),
                },
            },
        },
    },
})
if err != nil {
    panic(err)
}
fmt.Println(environment.ID) // env_...
```

Two values are returned: the environment and an error. The new environment's identifier is in `environment.ID` and has the form `env_...`. This example also chooses limited networking.